Days, not months, is how Anthropic says the path from "I have an idea" to "I have a product" is now measured. The construction of real infrastructure for real users is left to AI, and the founder concentrates on deciding what gets built and for what reason. Anthropic makes the claim in its discussion of agentic coding tools, which generate, test, debug and refactor code at a founder's direction, in "The founder's playbook: Building an AI-native startup."